**A teammate reran our provisioning job against Slack channels that Claude Tag already knew about, and one call was refused. Did that wipe the channel's configuration?**

It didn't. The Claude Tag API, a beta for Claude Enterprise organizations only, treats a setup request for a channel that is already set up as an update. The errors you get back are therefore an update's errors. When the request is refused, the channel keeps what it had stored.

The single exception is the reply mode exception, which applies after a `409` status, so check the channel's reply mode if that was the status your teammate saw. On a brand-new channel, by contrast, a refused setting leaves the channel set up with nothing stored.